A legacy `.xls` spreadsheet, `.ppt` deck, or `.doc` document kept in SharePoint or OneDrive is readable by Claude, and so are Excel, PowerPoint, and Word files generally. PDFs work too, as do plain-text files like `.csv`, `.md`, and `.txt`. OneNote content doesn't, and neither do formats outside these groups. That is the file support of Claude's Microsoft 365 connector.